To get an answer from Claude on Amazon Bedrock, the application's server has to tell AWS Bedrock what the user said and which model should respond. Both pieces of information travel together in the call that the server's Bedrock client makes. The first is carried as the user message, and the second is carried as the model ID.